A timeout that cuts one of the tunnel client's long-lived connections also ends the calls running on it. For that reason, a Claude Enterprise MCP tunnel should face no time or size limit on those connections from the device that relays its traffic to Anthropic. That device is the forward proxy. It must permit the stack's connections to Anthropic, which are the only ones that use it, and this holds whether or not it intercepts TLS.